Model shorthand in Managed Agents (beta) is the option to pass `model` on agent create as nothing more than a model name. An agent created with `model="claude-opus-5-6"` runs at `standard` speed. The string carries only the name, so `speed`, `effort` and `inference_geo` cannot be set through it. Those three settings belong in the config object form of `model`, where the model name goes in `id`.

```python
# Python, client.beta.agents.create arguments
model="claude-opus-5-6"                              # standard speed
model={"id": "claude-opus-5-6", "effort": "high"}    # config object
```